**One-time sign-in codes** is the organization setting that lets Claude find sign-in codes in users' connected apps and offer them for approval. Its default differs by plan. Team plans start with it on, and Enterprise plans start with it off. The Enterprise default changes on January 19, 2027, when the setting turns on by default wherever the feature is available, except in organizations whose owner has chosen to keep it off.